**Connecting claude-opus-5-5 to GitHub with the Claude Agent SDK**

An agent that queries GitHub through MCP (Model Context Protocol) needs a model, a server definition and tool rules. In the Claude Cookbook's observability agent notebook, dated September 12, 2025, the Python code picks `claude-opus-5-5`, registers the Docker-based server, blocks four other tools, uses the `acceptEdits` permission mode and loads no user or project settings. All of it goes into `ClaudeAgentOptions`, which `ClaudeSDKClient` receives as `options`.

```python
github_mcp = {"github": {
    "command": "docker",
    "args": ["run", "-i", "--rm", "-e", "GITHUB_PERSONAL_ACCESS_TOKEN",
             "ghcr.io/github/github-mcp-server"],
    "env": {"GITHUB_PERSONAL_ACCESS_TOKEN": os.environ.get("GITHUB_TOKEN")},
}}
options = ClaudeAgentOptions(
    model="claude-opus-5-5",
    mcp_servers=github_mcp,
    allowed_tools=["mcp__github"],
    disallowed_tools=["Bash", "Agent", "WebSearch", "WebFetch"],
    permission_mode="acceptEdits",
    setting_sources=[],
)
async with ClaudeSDKClient(options=options) as agent:
    await agent.query("Analyze the CI health for facebook/react repository.")
```